Finding work, submitting proposals and tracking jobs are the tasks a freelancer can do on Upwork through Claude. On the client side, the tasks are searching for and hiring talent, posting jobs and managing contracts. Both sets of tasks belong to a single Claude marketplace listing, the Upwork plugin, which names the client role and the freelancer role side by side.